Between 1 and 128 characters is the allowed length for a tool name listed in an "only" or "except" list for `web_fetch` URL sources in the Claude Managed Agents beta API. Letter case matters as well, because the value is compared exactly: a capital letter does not match its lowercase form, so "WEB_FETCH" differs from "web_fetch".

```json
{"type": "tool_reference", "name": "web_fetch"}
```

Both rules belong to the `name` field of the `BetaManagedAgentsWebFetchURLSourceToolReference` object.